**Q: `parallel([...])` in a Claude Code dynamic workflow script: does the script move on as each agent finishes, or wait?**

It waits. A dynamic workflow is a JavaScript script that orchestrates subagents, and `parallel([...])` runs a batch of those agents concurrently and then acts as a barrier. The script continues only once every agent in the batch has finished. Suppose ten verifier agents each check one claim in a report: code placed after the `parallel` call runs when all ten are done.

Concurrency has a ceiling. The runtime keeps up to 16 agents running at once, fewer on machines with limited CPU cores, and queues extra work until a slot frees up. When items should advance through stages independently instead, `pipeline(items, stage1, stage2, ...)` is the primitive for that.